# Specification: an outbound request check for a HIPAA-enabled Claude API organization

An organization with HIPAA readiness enabled must not send protected health information (PHI) through a feature rated "No" for HIPAA, and it cannot depend on the Claude API to block one. Enforcement is uneven: the beta header `thinking-display-titles-2026-12-01` draws a 400 error, whereas a request with the `browser` toolset goes through although the tool is not covered. This specification defines part of a check that the organization runs on its own `/v1/messages` requests.

**Rule 1: flag features that are eligible for zero data retention (ZDR) but not HIPAA.** ZDR here means Legacy ZDR and the beta Enterprise Frontier Safeguards ZDR.

| Marker in the request | Feature |
| :-- | :-- |
| `advisor` tool | Advisor tool |
| `browser` toolset | Browser use tool |
| `display: "titles"` | Thinking titles |
| `context_management` | Threshold compaction |
| `tool_search` tool | Tool search tool |
| `web_fetch` tool | Web fetch; `web_fetch_20260209` and later are ZDR eligible only with dynamic filtering off |
| `diagnostics` | Cache diagnostics, "Yes (qualified)" for ZDR |

**Rule 2: send strict schemas to review.** A tool with `strict: true` uses the grammar pipeline of structured outputs. Its JSON schema is the only item cached, for up to 24 hours since last use, and PHI must not appear in it.

**Rule 3: pass these options.** `inference_geo` (data residency), `effort`, `speed: "fast"` (fast mode) and mid-conversation `role: "system"` messages are eligible for ZDR and HIPAA readiness.

**Limits.** Features ineligible for both arrangements need rules of their own. Eligibility also differs from coverage under a business associate agreement (BAA), which the HIPAA Implementation Guide defines.